When a second WebSocket to Zoom is opened on a subscription that already has one, the earlier connection is closed. The reason is a cap of one connection for each subscription. This behavior is reported in the "Connection Limits" table of `connection.md`, the WebSocket guide in the Zoom plugin of anthropics/knowledge-work-plugins, where the entry reads "1 (opening new connection closes existing)".